When members of Anthropic's DevRel (developer relations) team find a Claude Code setup, skill or demo useful or fun, they have a public place to share it. That place is a playground rather than an official Anthropic product, and the same team is responsible for maintaining it. On GitHub it goes by the name anthropics/claude-code-playground.